# Design note: request features on a HIPAA-ready Claude API organization

**Context.** The service calls Anthropic's first-party Claude API from a HIPAA-ready API organization, and this note records which features sit inside Anthropic's Business Associate Agreement (BAA).

**Request path.** All model calls go through the Messages API, an Eligible Service under the BAA. Coverage of its features works as an allowlist with six entries: prompt caching, structured outputs, memory, web search, the bash tool and the text editor tool. Those six are covered under versions of the BAA accepted after 4/1/26, so the acceptance date needs checking before launch. A Messages API feature missing from the list is not covered.

**Ruled out.** Five features are outside the BAA and also cannot be accessed by HIPAA-ready API users:

- Batch API
- Files API (beta)
- Skills API (beta)
- Code Execution
- Web Fetch

The design cannot depend on any of them. Web search and Web Fetch are easy to confuse, but the first is on the covered list and the second is unavailable.

**Needs an administrator's decision.** External MCP (Model Context Protocol) belongs to a third category. It is available to use, but Anthropic's BAA doesn't cover data sent to third parties through it. An administrator who enables External MCP takes on responsibility for making sure the workforce uses it in compliance with applicable legal obligations.